**Building a status panel for the help desk**

Jonas, an internal tools developer at a retailer, wants a small panel that tells the help desk whether the company's Claude Desktop settings are being served and when someone last changed them. Today the help desk messages an administrator to ask.

A read from the Admin API endpoint `https://api.anthropic.com/v1/organizations/desktop_config`, with a key that has the `read:desktop_config` scope, supplies both answers. The response has these fields:

- `config`: the organization-wide configuration in the nested v2 bootstrap format. Header values appear as a placeholder.
- `status`: `active` or `disabled`.
- `group_settings`: the per-group permission policies.
- `version`: an integer that increases with every change.
- `checksum`: a digest of `config` and `group_settings` as returned.
- `updated_at`: the time of the last change.

Jonas's panel can show `status` and `updated_at` directly, and it can watch `version` to notice a change.